A Claude Enterprise organization that wants to give one of its RBAC Groups a new name sends a POST request to the path below, substituting the group's ID. The request works for groups that were not provisioned by an identity provider; those with source type `"scim"` can't be changed through the API. Organizations outside Claude Enterprise have no access to it. This beta operation of the Claude API is called Update RBAC Group.

```
POST /v1/organizations/rbac_groups/{rbac_group_id}
```